**Ten server-tool iterations per request**

When Claude uses server tools such as web search through the Messages API, a sampling loop on the server side runs those tools. The loop has an iteration limit, and the default is 10 per request. If Claude is still working when the limit is reached, the API returns the response with the turn unfinished. The signal for this situation is `stop_reason: "pause_turn"`, which tells the calling code that the loop ran out of iterations and that the turn can be continued.